# Worked example: semantic search with `voyage-2`

The Claude Cookbooks embeddings guide demonstrates retrieval with Voyage AI embeddings on a corpus of six one-sentence documents, covering the Mediterranean diet, photosynthesis, 20th-century innovations, rivers, an Apple conference call and Shakespeare. An embedding is a vector that represents a text, and the search looks for the document vector nearest to the query vector.

**1. Embed the corpus.** With the six strings in a list called `documents`, the call marks them as documents:

```python
import voyageai

vo = voyageai.Client()

doc_embds = vo.embed(
    documents, model="voyage-2", input_type="document"
).embeddings
```

**2. Embed the question.** The query goes in as a one-item list with `input_type="query"`, and `[0]` extracts its single vector:

```python
query = "When is Apple's conference call scheduled?"

query_embd = vo.embed(
    [query], model="voyage-2", input_type="query"
).embeddings[0]
```

**3. Find the nearest neighbor.** Because Voyage embeddings are normalized to length 1, a dot product gives the same result as cosine similarity:

```python
import numpy as np

similarities = np.dot(doc_embds, query_embd)

retrieved_id = np.argmax(similarities)
print(documents[retrieved_id])
```

**Result.** With `voyage-2`, the printed text is the fifth document, the one that answers the question:

```
Apple’s conference call to discuss fourth fiscal quarter results and business updates is scheduled for Thursday, November 2, 2023 at 2:00 p.m. PT / 5:00 p.m. ET.
```

Readers who want a detailed treatment of RAG with embeddings, vector databases included, are sent by the guide to the notebook `third_party/Pinecone/rag_using_pinecone.ipynb`.